Priyanka coordinates her company's replies to the cases about flagged messages that Anthropic sends. Her tracker shows how long each case has been waiting, but the number sometimes drops back to zero overnight. It turns out the tracker counts from the last-changed time.

Cases from the Claude API's beta List Review Cases endpoint (`GET /v1/compliance/review/cases`) carry two date-time fields with different jobs. `created_at` is when Anthropic sent the case, and the time to respond starts there. `updated_at` is when the case last changed. It changes when Anthropic sends the case, when the case closes, and when Anthropic sends a notice about the case.

A new notice therefore moves `updated_at`, which explains the resets. Priyanka should count elapsed time from `created_at` and use `updated_at` to spot cases with new activity.